"Saw you filed for the Kellogg Street building. Congratulations." An opening like this names something specific about the prospect and shows that the sender really looked. It is offered as the good alternative to telling Ridgeline Property Group that the sender was "really impressed by the portfolio you've built," since praise of that kind is so common in cold email that it marks the message as mass-sent from its first line. The contrast appears among the gotchas for outreach-composer, a skill in Anthropic's Small Business plugin.